**Q: I assumed a startup hook in Claude Code could name the session every time it fires. Is that right?**

Not every time. A `SessionStart` hook sets the session title by returning `sessionTitle` inside `hookSpecificOutput`, and the field applies when the hook's `source` input is `"startup"`, `"resume"`, or `"fork"`. The `source` field tells the hook how the session started. Its other two values, `"clear"` (after `/clear`) and `"compact"` (after auto or manual compaction), are not among the cases where the title applies.

```json
{
  "hookSpecificOutput": {
    "hookEventName": "SessionStart",
    "sessionTitle": "auth-refactor"
  }
}
```

To avoid overwriting a custom title that already exists, have the hook check the `session_title` input field first.